`/v1/messages` requests that use `context_management` for threshold compaction have the HIPAA status "Not eligible". Threshold compaction is the beta feature of the Claude Messages API that writes a summary of older context once the conversation's input tokens reach a set threshold. Because of that status, a workload that requires HIPAA eligibility cannot depend on this feature for managing long conversations.